**Q: Upgraded my connector this morning so it can serve skills, and nothing shows up in Claude. Did I break something, or is there a lag?**

There can be a lag. After a connector starts to serve MCP revision 2026-07-28, the revision used for serving skills to Claude, its skills can take a day to show. Later on, a changed skill list can take hours to show in Claude chats.

While you wait, you can check the server directly in Claude Code. Add it with `claude mcp add`, enter `/mcp`, select the server, and look for **Protocol** 2026-07-28 and **View skills**. Also confirm that your chat is one that loads skills; most chats with **Auto** selected in the model picker don't.